A meal-kit company deliberately saved its ingredient-substitution agent with `effort` at `low`. For premium subscribers, the backend swaps in a different model per conversation, and the developer takes it for granted that the low setting comes along.

It doesn't. In Claude Managed Agents (beta), a per-session `model` override does not inherit the agent's `effort`. If the override omits the field, the session runs at the default effort level of the overriding model. An `effort` value inside the override sets the level for that session, so the backend should state it on `client.beta.sessions.create`:

```python
agent={
    "type": "agent_with_overrides",
    "id": "agent_abc123",
    "model": {"id": "claude-opus-5-6", "effort": "low"},
}
```

Accepted levels are `low`, `medium`, `high`, `xhigh` and `max`, given as a string or as `{type: "<level>"}`.